**Provisioning partner skills from the Claude skills directory**

Partner-built skills in the Claude skills directory can be provisioned by admins across their whole organization. A skill is a repeatable workflow taught to Claude, and the directory holds ones made by partners such as Notion, Canva, Figma and Atlassian. Anthropic's December 18, 2025 announcement says that provisioning them gives teams immediate access to workflows for tools they already use, with no custom development required.